**Q: Am I right that Henji, the reply agent Shahboz Ibragimov built, prepares drafts and he's the one who sends them?**

A: Yes. Henji ("reply") belongs to the Nakama, the agent fleet that Ibragimov of Anthropic's Japan team runs on Claude Managed Agents. As he described it in October 2026, Henji scans his inbox hourly for customer emails that need a response and prepares a draft reply for them. The draft is in Japanese or English, depending on the thread, and it draws on the fleet's shared knowledge base, the same one used by the lead-triage agent Sabaki. Ibragimov can then review the draft, edit it and send it.